**How to get an interactive theory-of-change diagram from Claude**

A theory of change is the chain of cause and effect that connects a program's inputs to its intended impact. These steps produce one in a chat with Claude, drawn as boxes joined by arrows you can click to read the assumption behind each link.

1. **Describe the program briefly.** There is nothing to upload. Say who you serve, what you do and which outcome you are aiming for. One or two sentences are enough, and Claude supplies the causal logic between those points.

2. **Decide whether to paste existing material.** If you have a formal logic model or a paragraph from a grant narrative handy, paste it so that Claude builds the chain from your framing instead of a generic one. This step is optional, and skipping it has a benefit: a vague start often brings out assumptions you didn't realize you were making.

3. **Send the prompt.** A program officer who runs a mentoring program could write:

   > I run a youth mentoring program. We pair high schoolers with adult mentors for weekly meetings over a year, and the goal is higher graduation rates. Show me our theory of change, and I want to be able to click the arrows between boxes to see what assumption each one is riding on. Where are the weak links?

4. **Click through the arrows.** Each one shows what has to be true for that step to hold.

5. **Keep the result.** Hover over the chain to see options for copying it as an image, which works for a slide. If you expect to reopen the diagram later and click through it again, ask Claude to turn it into an artifact.